**Q: We want Zoom meetings in our web app quickly, and honestly we're happy if it looks like normal Zoom and fills the whole screen. I'm thinking Client View is the one for us. Sound right?**

Yes, that matches the guidance in the Zoom plugin's zoom-meeting-sdk-web skill. For the Zoom Meeting SDK for Web, the skill recommends Client View when you want the familiar Zoom meeting interface, when quick integration takes priority over customization, and when a full-page meeting experience is acceptable. Your situation fits all three. Client View is the option that uses the global `ZoomMtg` object with callbacks and takes over the page. The skill sums it up as best for quick integration and the standard Zoom UI.